**To mention the model or leave it out**

A fitness-coaching app is about to ship a workout planner called Stride. The designer would like a clean screen showing only the app's own name, while the marketing lead wants to advertise the technology underneath. Both assume a rule settles it for them.

The planner is built on Claude Managed Agents (beta), and for partners integrating it, Claude branding is optional. The designer's version, with no mention of Claude, is acceptable. Marketing's version is possible too, but once a product references Claude, Anthropic's branding rules apply.

Allowed forms are "Claude Agent" (preferred for dropdown menus), "Claude" inside a menu already labeled "Agents", and "{YourAgentName} Powered by Claude" for an existing agent name, here "Stride Powered by Claude". Not allowed are "Claude Code", "Claude Code Agent", "Claude Cowork", "Claude Cowork Agent", and visuals that mimic Claude Code.